A community radio station's playlist agent needs two logins. One is an OAuth connection to a music library's MCP server (an external tool server), and the other is a key for a streaming host's plain HTTP API. The developer expects to build two secret stores and a token-renewal job.

A vault in Claude Managed Agents covers both cases. Vaults hold credentials for MCP servers and also `environment_variable` credentials for non-MCP services such as CLIs, SDKs and direct API calls.

Create each credential with `client.beta.vaults.credentials.create`, then attach the vault to the session through `vault_ids`. The renewal job is unnecessary, because Anthropic auto-refreshes OAuth tokens using the stored refresh token.

The streaming host's key is substituted at egress, so the sandbox sees only a placeholder unless a service sends the secret back. The agent's `mcp_servers` array carries no auth at all.